An API key helper used on a direct connection to Anthropic is one of the settings that prevent Code Mode from starting in Claude Code. It is an example and not the only such setting. A setup can therefore meet the version, account, model, and installation requirements and still be blocked. Code Mode is the experimental, off-by-default feature where Claude makes tool calls through JavaScript that Claude Code runs in the session.